Who writes the message that a blocked user reads? Under Inference hooks, which only Claude Enterprise organizations can enable, the organization does, through the AI security server that denied the request. The server's text is shown to the end user, and it is truncated at 500 characters. An explanation that runs longer is cut off at that point, so the wording should address the user and fit within the limit. The server supplies this message as `deny_reason`.